**Before enabling tool search, which parts of my tool definitions deserve editing time? Which text is searchable?**

Four parts are covered. Claude's tool search tool, which discovers tools on demand on Claude 4.5 and later models, searches a catalog made up of:

- tool names
- tool descriptions
- argument names
- argument descriptions

Take a tool called `search_files`, described as "Search through files in the workspace", with arguments `query` and `file_types`. The word "workspace" appears only in the description, and `file_types` only as an argument name, yet both are part of what Claude searches. Wording anywhere in those four places can therefore lead to a match, so don't limit your edits to the tool's name.